# Troubleshooting: hashes and empty fields for Claude-generated files (Compliance API)

This entry covers `GET /v1/compliance/apps/chats/generated-files/{claude_gen_file_id}` in the Claude Compliance API, which describes a file that the assistant created via tool use.

**The response contains no file contents.** That is how the endpoint works: it returns metadata. Download the bytes from the sibling `/content` endpoint.

**The `md5` field is null.** The field carries the MD5 of the stored file as lowercase hex, and it is null when no stored hash is available. The `/content` endpoint offers another hash, because it sets a `Content-MD5` header on the download.

**The `md5` field and the `Content-MD5` header look different.** They are encoded differently and defined over different things. The `md5` field is lowercase hex and describes the stored file. The `Content-MD5` header is base64, following RFC 1864, and is computed over the exact bytes that were served. To check a download against the header, encode your own digest in base64. This Python function uses only the standard library:

```python
import base64
import hashlib

def matches_header(body: bytes, content_md5: str) -> bool:
    digest = hashlib.md5(body).digest()
    return base64.b64encode(digest).decode() == content_md5
```

**The size, type or timestamp is missing.** Three descriptive fields are filled in when the information is available and can otherwise be null. They are `size_bytes`, a number giving the stored file's size in bytes, `mime_type`, the stored file's MIME type, and `created_at`, the file's creation timestamp in date-time format. A null in one of them means that the value is not available for that file.